# Code review: hook definitions for a Claude Code project

A teammate submitted hooks meant to run when Claude Code uses its `Edit` and `Write` tools. A hook's `matcher` field decides which tool names it responds to. The review raised four comments.

**Comment 1: placement.** The hooks arrived in a separate file of their own. Claude Code expects them under the `"hooks"` key in a settings file, so as submitted they would not show up when you run `/hooks`. Please move them into `settings.json`.

**Comment 2: array matcher under `PreToolUse`.**

```json
"matcher": ["Edit", "Write"]
```

The value has to be one string. Claude Code would flag this entry as an invalid setting when an interactive session starts, and `claude doctor` would list it as well. Because it is under `PreToolUse`, the file's remaining hooks would be dropped along with it; `PermissionRequest` and `PreSkillShellCommand` behave the same way. Suggested change:

```json
"matcher": "Edit|Write"
```

**Comment 3: comma separator.**

```json
"matcher": "Edit,Write"
```

On v2.1.191 and later this matches the same tools as `"Edit|Write"`. Before v2.1.191, the comma fell through to regex evaluation and the matcher never matched. Anyone on the team who has not reached v2.1.191 needs the `|` form.

**Comment 4: typo.**

```json
"matcher": "Wirte"
```

A misspelled tool name gives a matcher that matches nothing, and the hook fails silently. It can still be listed in `/hooks`, so the listing alone does not confirm that it works. Whenever a listed hook doesn't fire, the matcher is the usual cause. This one should read `"Write"`.